Players of a sprawling board game type rules questions into a companion app, which needs each answer in fixed fields (ruling, phase, exceptions). The developer also wants every ruling to point back to its rulebook passage, so she switches on both options in one request. The Claude API answers with a 400 error.

The two options are JSON outputs, which hold Claude's response to a schema sent in `output_config.format`, and citations. They can't share a request. Citations work by interleaving citation blocks with text, and that layout conflicts with strict JSON schema constraints, so the API rejects any request that enables citations while setting `output_config.format`.

To clear the error, she keeps only one of the two in a given request. Anthropic documents a separate approach for extracting structured data with a citation for each value, which matches her goal of traceable rulings.